`zp-init-config` is the message type that initializes Zoom Phone Smart Embed in the partner-built Zoom plugin's Smart Embed postMessage Bridge Pattern example. The host page posts an object with that `type` and puts its configuration in the `data` field. Here `iframe` is the embedded phone iframe and `ZOOM_ORIGIN` is `'https://applications.zoom.us'`.

```javascript
function initSmartEmbed(config) {
  iframe?.contentWindow?.postMessage({
    type: 'zp-init-config',
    data: config,
  }, ZOOM_ORIGIN);
}
```